**`INGRESS_TRAFFIC_INTERNAL_LOAD_BALANCER` for Claude Gateway**

`INGRESS_TRAFFIC_INTERNAL_LOAD_BALANCER` is the ingress value to use in the Claude Gateway Terraform module for Cloud Run when the gateway needs a custom internal hostname or the operator's own TLS certificate.

```hcl
ingress = "INGRESS_TRAFFIC_INTERNAL_LOAD_BALANCER"
```

With this value set, the operator fronts the service with their own internal Application Load Balancer. The module does not provision that load balancer, so it has to be created separately.